**Setting `settingSources` explicitly**

`settingSources` (`setting_sources` in Python) selects the filesystem sources from which the Claude Agent SDK loads Agent Skills. When you set it yourself, include `'project'` to keep project skills and skills from added directories, and include `'user'` to keep your personal skills. Alternatively, the `plugins` option loads skills from a specific path.

```typescript
const options = { settingSources: ["user", "project"] };
```